**I'm an Owner on a Team plan. How do I control where people's Claude Science code runs, and what's enabled out of the box?**

On Team and Enterprise plans, Owners set this in **Organization settings > Claude Science**. The settings show up only after Claude Science is set up, and not every organization has them yet. There are four:

* **Cloud** runs code in Anthropic's cloud and defaults to On.
* **Members' computers** runs code in a virtual machine on a member's own computer. It's On for Team, while Enterprise organizations choose during set-up.
* **Remote Control** connects a server or cluster with remote control and defaults to Off.
* **SSH** connects a server or cluster over SSH, where shell commands have no sandbox, and defaults to On.